Tomás, an informatics engineer, has blocked out two weeks to build whatever glue his scientists need in order to question their Benchling data from Claude. He has already confirmed that the company's tenant has Benchling AI (Deep Research) enabled, has API access through the V3 APIs including the AI Agents endpoint, and has Benchling remote MCP enabled.

Those are the access criteria for the Benchling integration in Claude, and customers who meet them need no additional setup beyond two things: connecting Claude to the Benchling connector and authenticating with Benchling login credentials. On a Claude Team or Enterprise plan, an Organization Owner adds the connector under Admin settings > Connectors with a Server URL from Benchling. An individual user goes to Settings > Connectors, clicks "Connect" and authenticates with a Benchling account.